A podcast producer hosts guest interviews over Zoom and wants a headless Linux program to sit in the call and capture the picture frame by frame. Her developer can't tell where the frames are supposed to arrive.

The Zoom plugin, a partner-built Claude plugin in the anthropics/knowledge-work-plugins repository, covers this in its "High-Level Scenarios for Meeting SDK Linux" guide. Its recording-bot pattern uses a delegate, a class whose method receives the incoming data. For video, the class derives from `IZoomSDKRendererDelegate` and overrides one callback:

```cpp
class VideoRecorderDelegate : public IZoomSDKRendererDelegate {
    std::ofstream videoFile;

    void onRawDataFrameReceived(YUVRawDataI420* data) override {
        int width = data->GetStreamWidth();
        int height = data->GetStreamHeight();
    }
};
```

Order matters. The bot first joins the meeting, then starts raw recording with `StartRawRecording()`, which enables raw data access. Only after those two steps does it subscribe to video and audio.